**Q: Surely there's a beta header that protects the prompt cache when thinking blocks get discarded? There seems to be one for everything else.**

There isn't one for this case. Thinking blocks are the reasoning blocks from earlier turns that you pass back in `messages`. The Claude API sometimes drops one on a request: for example, when it is replayed to a model that can't read it, or through a history-editing-check `drop_block`. The messages cache then changes from that block's position onward, and no cache-preserving form exists.

The damage is limited to messages. The tools cache and the system cache remain intact.

What keeps the cache whole is passing back, unchanged, thinking blocks that the receiving model is able to read.